If each cron-fired run of an agent needs an attached file or a GitHub repository, its Claude Managed Agents (beta) scheduled deployment has to point at a cloud environment, since `file` and `github_repository` resources depend on one. A deployment aimed at a self-hosted environment does not get those two. It can still attach a memory store, provided an SDK worker is in place, and that resource type is `memory_store`.